**Testing with web fetch disabled org-wide: my Messages API script errors out, but in Claude Managed Agents only the agent sees an error. Bug?**

That is the intended behavior. The web fetch controls released on October 20, 2026 let an admin turn web fetch off on the Claude Console's **Capabilities** page, and the two products report the setting differently:

- **Messages API:** a request that includes the web fetch tool fails with a 400 error, which your code receives.
- **Claude Managed Agents:** inside a session, `web_fetch` calls return an error result to the agent.

The same setting causes both outcomes. When you debug a Managed Agents session, look at the results of its `web_fetch` calls, because that is where the error appears.